A logistics team runs a shipment booking agent on `claude-opus-5-5` with strict mode turned on for its tools. The catalog has grown, and the team wants tools loaded only when needed. One engineer hesitates, suspecting that each newly found tool would force the API to rebuild something behind the scenes.

Strict mode in the Claude API relies on a grammar that the API compiles. On Claude 5.5 and earlier models, that grammar is built from the full list of tools. Combining strict mode with `defer_loading` therefore doesn't make the API recompile it.

The `defer_loading: true` flag works with the tool search tool (Claude 4.5 and later models) and keeps a tool out of Claude's context until a search discovers it. Deferred definitions are still sent in the `tools` array on every request. The statement about recompiling is scoped to Claude 5.5 and earlier models, which includes this team's model.